# Decision Guide: Which Compliance API Activity Type Answers the Question?

The Claude Compliance API endpoint `GET /v1/compliance/activities` accepts an `activity_types[]` filter, which cannot be combined with `exclude_activity_types[]`. Pick the type that matches the question being asked.

| Question | Activity type | Fields to read |
|---|---|---|
| Were an in-app survey's responses downloaded? | `claude_survey_responses_exported` | `survey_id`, `response_count` |
| Whose seat tier changed? | `claude_user_seat_tier_updated` | `user_id`, `user_email` |
| Which plugin CLI op had its permission ceiling changed? | `cli_plugin_exec_policy_updated` | `cli_name`, `op_name`, `plugin_id`, `plugin_name`, `marketplace_id` |
| Was a command added, removed or swapped? | `claude_command_created`, `claude_command_deleted`, `claude_command_replaced` | `command_id`, `command_name` |
| Did Claude Design content become a claude.ai artifact? | `design_project_artifact_published` | `design_project_id` |

**Surveys.** The export activity means that an organization admin downloaded the responses as a CSV file. `survey_id` is a tagged ID like "srvy_01HX...", and `response_count` says how many submitted responses the export included.

**Seats.** `user_id` is the member's tagged ID, while `user_email` is the address the member had at the time of the change.

**Plugin CLIs.** This type covers an admin either setting or clearing a per-op ceiling. `cli_name` is the name declared by the plugin manifest, and an `op_name` of `'*'` refers to the per-CLI default rather than a single op.

**Commands.** On all three command types, `command_id` and `command_name` are optional and may be null.

**Claude Design.** The `DesignProjectArtifactPublished` object records that a project's content was published as a claude.ai artifact. Publishing makes a snapshot of one of the project's files viewable outside the project's sharing settings.